Some small business owners can get neither capital nor quality mentorship from a traditional bank. Backing those owners, so that good jobs are created in their communities, is the purpose of one small North American nonprofit that appears among Claude's customer case studies. That mission-driven community lender is Pacific Community Ventures, abbreviated PCV.